A property-management chatbot on Claude Opus 5.5 looks up stored history by building address. Two tenants of the same building open chats, and blocks from one thread end up in the other's request. On a long thread, the Claude API's diagnosis reads `foreign_prefix` with kind `unrelated`.

Preserved thinking ties each `thinking` block, through its `signature`, to the conversation that produced it. The `foreign_prefix` pattern means a block from another conversation was replayed. Comparing consecutive requests doesn't explain it, since the block belongs to a different conversation altogether. The fix lies in the session keying: the session keys and any multiplexed store, where one key must identify one conversation.

Length affects the label. The same mix-up on a short conversation reports an ordinary `multiple` / `system_and_tools_changed`, so that diagnosis on a fresh chat can also point to crossed sessions.